A guard program can be meant to block a tool call, yet the call still goes through, when a Claude Code PowerShell hook on Windows (as used by Claude Desktop on 3P) reports 0. One cause is launching the program as a script's final line, which yields 0 even if the program returned 2, so launch it from the hook's command, as in `"command": "& \"C:\\path\\guard.exe\""`. The other cause appears when the program never starts: despite `"onFailure": "block"`, the command returns 0 if it closes with `exit $LASTEXITCODE`, so leave that ending off.